**Where the MCP Inspector web client finds its session token**

The session token, which the MCP Inspector's web backend requires on its `/api/*` routes, is recovered by the browser app from three places, checked in this priority order:

1. `window.__INSPECTOR_API_TOKEN__`, which is injected into `index.html` on every page load.
2. A `?MCP_INSPECTOR_API_TOKEN=...` query string, the form that appears in the URL the launcher prints.
3. `sessionStorage`, which serves as a backstop.

The first source is the reason a bookmark or a reload of the bare URL keeps working.